**Q: Does my use-type answer in the Verification Portal wait until I click Accept terms for EFS?**

Don't count on that. The Verification Portal can ask its questions before you accept the terms for Enterprise Frontier Safeguards (EFS, in beta), and your answer about use can take effect immediately. The questions cover your organization and other organizations linked to it: how your company uses each one, and whether each processes protected health information (PHI).

Switching to **Customer use**, the answer for products or services that outsiders use, ends any access that is only for internal use and can block some requests. You also can't return to **Internal use** yourself. That reversal requires contacting Anthropic support, so settle the answer before you submit it.